"Why does the summary miss the cause we ruled out on Tuesday?" asks a chemist whose lab-notebook assistant runs on Claude Mythos 5.1. The developer had written a custom prompt for the automatic summaries, and the ruling-out appeared only in the model's reasoning, never in a reply.

The assistant uses threshold compaction, the Claude API's server-side summarizing of a long conversation. On models with preserved thinking, Claude Mythos 5.1 among them, two properties apply. The summary is written by the model named in the request, so here Claude Mythos 5.1 writes it. When custom `instructions` are supplied, that summary is made without the earlier thinking, which explains the gap.

If the summarizer must see the reasoning, consider on-demand compaction (beta `compact-2026-09-04`), whose summarizer always reads it. Confirm first that the beta is available for your model and platform.